**Two departments are merging, so one of their Claude Enterprise groups is redundant. Is dropping it purely cosmetic?**

It has real effects, in two areas. When you delete a group through the Admin API, the people in it lose the permissions granted by the roles attached to that group. If the group had a spend limit, that limit also stops applying to them. So one deletion changes both what those people can do and how their spending is capped.

Their organization membership is untouched: everyone who was in the group remains a member of their organization. The deletion needs an Enterprise Admin API key with `write:rbac_groups`. A group provisioned by your identity provider (`source_type: "scim"`) can't be deleted this way, and the request returns 400.